**Q: Charge codes on Claude projects: possible?**

Yes. One entry in the Claude changelog, marked as beta, describes tagging projects with your charge codes or client-matter numbers and then seeing most project spend grouped by tag. A tag here is one of those identifiers attached to a project, and the grouping covers most project spend, which is the changelog's own qualifier.

The changelog also carries a separate entry saying that Project tags is generally available for eligible Claude Enterprise organizations. That entry covers projects, chats, and sessions, tagged with codes the organization already uses. The beta entry is the one that names charge codes and client-matter numbers specifically.